**I'm sketching a plan for my first company, and every mentor gives me the same raise-then-hire sequence. How does Anthropic describe that traditional path, and what does it say has changed?**

Anthropic's guide "The Founder's Playbook: Building an AI-Native Startup" lays out the traditional startup growth arc from idea to scale as a chain: validate → raise → hire → build → raise again → grow → hire more → repeat. In that sequence, a founder raises money and hires people before building, then raises and hires again in order to keep going. The Playbook argues that AI has erased the expectation behind this arc, namely that each new phase in the startup lifecycle requires a bigger team, a different skill set and a fresh funding round. Anthropic's guide remaps the Idea, MVP, Launch and Scale stages for 2026 accordingly.